Claude Desktop on 3P is the route to Claude Code Desktop for users of a cloud provider, since Claude Code Desktop otherwise requires a Claude subscription. It runs the Code tab and gives Desktop partial support on Amazon Bedrock, Microsoft Foundry, Google Cloud (Google managed), Claude Platform on AWS, and Google Cloud (Anthropic managed). Claude Platform on AWS and Google Cloud (Anthropic managed) require Claude Desktop v19.9903.0 or later for this.